**Sending beta headers from a Claude Code `-p` run**

To have a beta header such as `context-1m-2025-08-07` travel with the API requests of a non-interactive Claude Code query, add it to the command through `--betas`. Two conditions apply: the command uses `-p`, and you authenticate with an API key, since the option isn't offered to other users.

```bash
claude -p "query" --betas context-1m-2025-08-07
```